A volunteer who maintains a community theater's website, Gil, asked Claude for "some color" and got a page where several mild shades shared the space evenly and nothing stood out.

For this, the Claude Cookbook's frontend aesthetics prompt (October 2025, used in the guide with `claude-sonnet-5-5`) has a dedicated color instruction. It asks Claude to commit to one cohesive aesthetic and to use CSS variables for consistency. It also takes a side on palettes, stating that dominant colors with sharp accents outperform timid, evenly distributed ones. The exact wording is:

```text
Color & Theme: Commit to a cohesive aesthetic. Use CSS variables for consistency. Dominant colors with sharp accents outperform timid, evenly-distributed palettes. Draw from IDE themes and cultural aesthetics for inspiration.
```

Gil gets this instruction by appending the prompt to his system prompt or CLAUDE.md file, and he can suggest an inspiration without being overly prescriptive.